**SEP-2549: TTL for List Results**

SEP-2549, titled "TTL for List Results", is a Standards Track proposal for the Model Context Protocol (MCP). Caitie McCaffrey authored it, and it was created on 2026-04-09. Its status is Final, which means the text is preserved as a historical record of the design as it was accepted. Changes made to the protocol after finalization do not appear in it. An implementer who needs the authoritative requirements for caching MCP list results should consult the current MCP specification and its changelog.